**A pop-up dialog can stall Claude's browser actions**

Suppose Claude is working on a web page from Claude Code and its browser commands suddenly stop having any effect. A JavaScript alert, confirm or prompt dialog may be blocking the page, so closing it by hand in Chrome and telling Claude to carry on is the first remedy. If nothing changes, a fresh tab created by Claude is the next thing to try. The last step of the sequence is to open `chrome://extensions`, switch the Claude in Chrome extension off, and switch it back on, which restarts it.